Oral and teacher-led tasks do not belong on a printed worksheet. The `k12-lesson-plan-creation` skill from anthropics/k12-teacher-skills keeps them off by setting a task's `student` value to `null`, so the student page prints nothing for it. For other tasks, students see only two things in a fixed order: the task from the `student` facet, followed by what it works on from any `stimulus` blocks. This is how a student page renders a faceted key, an object of the form `{teacher: …, student: …, stimulus: [blocks]}`, from the `shared` block of `lesson.json`.